# File Inventory: What Is Secret in a Docker Compose MCP Tunnel Directory?

Before backing up, sharing or deleting the working directory of an MCP tunnel on Claude Platform (research preview), sort its contents into sensitive and harmless. For a Docker Compose deployment the inventory is short.

| Location | Contents | Secret? |
|---|---|---|
| `data/` | Private keys and certificates | Yes |
| `data/tunnel-token` | Tunnel token, programmatic flow | Yes |
| Shell environment | Tunnel token, manual flow | Yes |
| `config/` | Configuration | No |
| `docker-compose.yaml` | Compose definition | No |

**While the tunnel runs.** Private keys and tunnel tokens fall under the organization's secrets-management practices for protection at rest. The token's location depends on the setup flow, so an operator who used the manual flow should look in the shell environment and not in `data/tunnel-token`. A Helm deployment holds its credentials in Kubernetes Secrets instead. The server certificate and the tunnel token should also be rotated regularly, and at once when compromise is suspected.

**When the tunnel is retired.** The inventory explains the shape of the teardown. Stop the stack with `docker compose down`, archive the tunnel from the **MCP tunnels** list in the Claude Console, and remove the directory that holds the stored credentials:

```bash
sudo rm -rf data
```

Since `config/` and `docker-compose.yaml` are free of secrets, keeping them is reasonable when re-provisioning is planned. Otherwise they can be removed as well.